The doc-coauthoring skill, in Anthropic's anthropics/skills GitHub repository, is a set of instructions that has Claude guide a user through writing documentation, proposals, technical specs and decision docs. Its second stage is called "Refinement & Structure". The stated goal of Stage 2 is to build the document section by section through brainstorming, curation and iterative refinement. It follows Stage 1, Context Gathering, and comes before Stage 3, Reader Testing.